Zoom Cobrowse has two distribution patterns, the CDN path and the npm path, according to the Cobrowse runbook of the Zoom plugin for Claude. The CDN path pairs the customer SDK with a Zoom-hosted agent desk iframe. The npm path is a custom integration, and on it BYOP mode is required for custom PIN control. Using the npm agent integration without BYOP expectations leads to flow mismatches.